**Finding an uploaded file's identifier, size and dates**

After a successful upload to the Claude API, details about the file arrive in the body of the 200 response from `POST /v1/files` (Upload File). In the example response, the identifier `file_011CNha8iCJcU1wXNR6q4V8w` sits in `id`. The name `document.pdf` is in `filename`, the media type `application/pdf` is in `mime_type`, and the byte count `102400` is in `size_bytes`. Two timestamps appear, under `created_at` and `expires_at`. The remaining fields are `type`, holding `"file"`, and `downloadable`, which that example shows as `false`.